**Timeline: MCP proposals on governance, process, clients and SDKs**

The Model Context Protocol (MCP) index of Specification Enhancement Proposals (SEPs), its numbered change proposals, holds 46 entries typed as Standards Track, Extensions Track or Process. This timeline orders a selection by creation date. All are Final (finalized, reference implementation complete) except the last.

- **2025-01-15:** SEP-2149, group governance and charter template (Process).
- **2025-07-08:** SEP-932, Model Context Protocol governance (Process).
- **2025-07-17:** SEP-994, shared communication practices (Process).
- **2025-07-22:** SEP-1024, "MCP Client Security Requirements for Local Server Installation" (Standards Track).
- **2025-08-05:** SEP-1302, formalizing working groups and interest groups (Standards Track).
- **2025-10-29:** SEP-1730, "SDKs Tiering System" (Standards Track).
- **2025-11-20:** SEP-1850, PR-based SEP workflow (Process).
- **2025-12-05:** SEP-2085, governance succession and amendment procedures (Process).
- **2026-01-15:** SEP-2148, contributor ladder (Process).
- **2026-03-27:** SEP-2484, requiring conformance tests for Standards Track SEPs to reach Final status (Process).
- **2026-09-17:** SEP-3398, "Release Cycle Updates" (Process).

SEP-3398 is the only one of the 46 with the status Accepted, which means accepted and awaiting a reference implementation. The remaining 45 are Final.

Numbers and creation dates do not always run in the same order. SEP-2149 is listed with a creation date earlier than that of SEP-932, and a full year earlier than that of its neighbor SEP-2148.